"Claude is unavailable for this document" is the message that Claude for Microsoft 365 shows Claude for Government members on a blocked file. Blocking is based on Microsoft Purview sensitivity labels that administrators choose, through rules set to **Block** or **Allow only matching files**, and rules can also prevent attaching such files. An unreadable label is treated as blocked for each feature that a rule covers. No rules are in place by default; administrators add them in **File access rules (Microsoft 365)** on the **Config** page.